**Q: Zoom Meeting SDK, Windows: which states can a recording report?**

Five, according to the Windows local-recording guide in the partner-built Zoom plugin from Anthropic's knowledge-work-plugins repository. They make up the `RecordingStatus` enum, which the recording event listener receives in `onRecordingStatus` when local recording status changes. `Recording_Start` and `Recording_Stop` mean recording started or stopped, and `Recording_Pause` means it is paused. `Recording_Connecting` indicates a connection to the recording service is being made. `Recording_DiskFull` signals a disk full error.

```cpp
enum RecordingStatus {
    Recording_Start,       // Recording started
    Recording_Stop,        // Recording stopped
    Recording_DiskFull,    // Disk full error
    Recording_Pause,       // Recording paused
    Recording_Connecting   // Connecting to recording service
};
```